Overfitting is the risk behind the prompt-set split in `/claude-api hillclimb`, the claude-api skill's workflow for improving a Claude-powered app against a fixed eval. Each round, an analyzer reads transcripts and proposes a change. By design, that change repairs the particular cases the analyzer looked at, so a score on those cases is tuned to them and overstates the gain. The figure that gets reported therefore has to be measured on cases whose transcripts the analyzer has never read.